A developer grades her Claude-powered SQL helper as pass or fail on 25 held-back questions, each run twice. A prompt edit lifts the pass rate by 6 points, and she wants to know whether that means anything.

The `/claude-api hillclimb` workflow in Claude's `claude-api` skill gives a quick estimate. For a binary pass rate, the half-width of the 95% confidence interval is roughly:

```
1/sqrt(n·reps)
```

Here `n` is the number of test cases and `reps` is how many times each prompt is run. With 25 test cases at 2 reps, the half-width is about ±14 points, which is much wider than her gain. With 50 cases at 2 reps it is about ±10. Test-set size and reps are two knobs on the same dial, so she can narrow the interval by adding cases or repeats.